A research engineer, Amara, works across a mixed project: Python modules, a Jupyter notebook of experiments, shell scripts, and a Windows build machine with PowerShell scripts. She is writing permission rules and needs to know which built-in Claude Code tool does each kind of work.

Four tools cover it. `Bash` executes shell commands in her environment, such as running the test suite. `PowerShell` executes PowerShell commands natively, where that tool is available. `Edit` makes targeted edits to specific files, like fixing one function in a module. `NotebookEdit` modifies Jupyter notebook cells, so it handles changes to her experiment notebook. These names are exact strings in permission rules, subagent tool lists and hook matchers, so a rule about notebook changes names `NotebookEdit` and a rule about shell commands names `Bash`.